**Q: Can the Skills Over MCP WG force clients to handle skills a certain way?**

It can't. Client implementation mandates are out of scope for the Skills Over MCP Working Group. The group may document patterns for how Model Context Protocol (MCP) clients work with agent skills, which are rich, structured instructions for agent workflows, but it may not require specific client behavior.

Client behavior is still one of the areas that skills solutions touch, together with the protocol spec, the registry schema, and SDK implementations. The group's in-scope work includes reference implementations that demonstrate skill discovery and consumption patterns, and guidance on authoring, discovering, and consuming skills.